**My `@` suggestion script for Claude Code needs the project directory, and it's not exactly quick. What environment does it get, and is there a time limit?**

A command configured under `fileSuggestion`, the setting that replaces the built-in `@` file path autocomplete, runs with the same environment variables that Claude Code gives to hooks. `CLAUDE_PROJECT_DIR` is one of them, so your script can read it directly.

On timing, Claude Code waits five seconds for the command and then stops waiting, so the search has to finish within that window. Querying a pre-built file index is one approach suited to a large monorepo. Under the status line and file suggestion gates, Claude Code turns the command off or runs only a managed value, without warning you.